Claude Ship, Anthropic's product for automating GitHub pull requests, does not start its two newer agents automatically. PR Steward, which works on review feedback, failing checks and merge conflicts, stays off until an admin turns it on. Claude Approvals, which applies the team's approval policy, runs only on repos that have a policy file.